A finance engineer at a logistics company wants to label this month's costly claude.ai projects by cost center. She would prefer a file she can feed to a script over building another API integration just to look up identifiers.

**Export CSV** in claude.ai fits. It is on the spend by project or tag page (`https://claude.ai/admin-settings/usage/projects`) under **Organization settings**, and it requires a role that can view spend by project. She chooses a period, up to the last 30 days, and groups by project. The IDs then appear in the **Project ID** column, ready for the project tag endpoints (beta).

The file covers both kinds of project: classic projects and projects in the new projects experience. Only those with spend in the chosen period are listed, so a project that has been idle longer than that will be absent.